The Claude API's Add Federation Rule Workspace endpoint (beta) refuses to enable an archived federation rule for a workspace. When the `federation_rule_id` in `POST /v1/organizations/federation_rules/{federation_rule_id}/workspaces` points to a workload identity federation rule that has been archived, the request is rejected with HTTP status 400. Only rules that are not archived can be enabled for a workspace through this endpoint.